A solutions architect at a credit union is sketching an automated help desk. She needs to decide which parts of the work matter most and should go to the language model.

Gradient Labs offers a reference point. In Anthropic's case study, Claude handles the two most critical functions of the company's support platform for financial institutions. The first is understanding customer queries within the context of Gradient Labs' knowledge graph, the company's knowledge base, so that responses are accurate. The second is executing standard operating procedures (SOPs), the multi-step processes used in financial services. Dimitri Masin of Gradient Labs described how Claude carries out an SOP: "by determining the next appropriate steps and utilizing relevant tools." The architect can read this as two roles, comprehension in context and procedure execution.